**Product coverage of `/v1/organizations/usage_report/messages`**

`/v1/organizations/usage_report/messages`, the legacy usage report, omits usage from some Claude products. Examples are Cowork, text chats in Claude, and Claude Code in the terminal. The beta Usage and Cost Analytics API counts that usage. A Claude Enterprise integration that called the legacy path with an Analytics API key can therefore see larger totals once it moves over, which it must do because the legacy path isn't available to Claude Enterprise organizations.